Every Sunday night, an amateur football league's website turns hundreds of score sheets into match recaps with Claude Sonnet 5. Each request repeats the same long style guide, and nobody reads the recaps before Monday. The volunteer developer suspects both facts could lower the bill and wants real numbers, including for other Claude models.

The Claude Platform Pricing page, https://platform.claude.com/docs/en/about-claude/pricing, holds the full price list, with batch discounts and prompt caching rates included. Batch API requests are 50% off input and output. Prompt caching has separate rates for writing to the cache and reading from it. On Claude Sonnet 5, base prices are $2 input and $10 output per million tokens (MTok); a 5m cache write is $2.50 / MTok, a 1h cache write $4 / MTok, and a cache read $0.20 / MTok. Cache read prices differ by model, so he should check each candidate model's rate there.